Reading a summary of the model's reasoning through the Claude API is something a request has to ask for on Sonnet 5+, Opus 4.7+, Mythos 5/5.1/5.2 and Fable 5/5.1/5.2. Requesting adaptive thinking alone, with `thinking={"type": "adaptive"}` in the Python SDK, returns empty thinking text on those models. The reason is a default of omitted for the `display` setting. Writing `thinking={"type": "adaptive", "display": "summarized"}` changes it, and the response then includes summarized thinking text.